A developer on a company Windows laptop runs Git from a shared network drive, with the PATH entry pointing at a `\\server\share` location. After an update, her Claude Code sessions in Claude Desktop use PowerShell, although they used Git Bash the week before.

The cause is Claude Desktop v4.23118.1 (2026-11-09), which changed how Claude Code on Windows finds the programs it starts itself, such as git. It no longer finds them through network (UNC) PATH entries, through relative PATH entries, or behind a link to a network share. Where Git is found only in one of those ways, sessions use PowerShell instead of Git Bash. To get Git Bash back, she needs a Git that Claude Code can find without going through a UNC entry, a relative entry or a link to a share.